**If I never mention a budget, does the latency workflow hide the paid options?**

*New to this. I ran `/claude-api latency-optimize` in Claude Code without saying whether I'd pay more per task, and I figured fast mode would be left out entirely.*

It still appears. With no answer from you, the workflow's cost limit defaults to no extra cost, meaning total Claude API cost per task stays at or below today's. Paid latency levers, which are speed-ups that add cost such as fast mode or pre-warming, are not dropped under that default. They are described with their price and labeled "above your cost limit". Where the limit is the default and not one you chose, the label says so as well. Raising the limit is left to you; the workflow never relaxes it by itself.